Eric Liu, a product manager at Notion, holds that "underneath, all agents are basically coding agents," and that this is unlocking many non-coding use cases. Speaking with Anthropic about Notion's use of Claude Managed Agents, he explained that synthesizing information into an artifact, whether a PDF, slides or something else, is roughly the same workflow that works really well in coding. He said Notion is seeing that workflow move into the rest of knowledge work.